"Confirm Lifecycle Order," the third check in the Video SDK Windows runbook of the partner-built Zoom plugin (anthropics/knowledge-work-plugins), sets out four steps for a Zoom Video SDK app:

1. Initialize the SDK client/context and register event listeners.
2. Generate or fetch the session token from the backend.
3. Join the session and establish media streams.
4. Handle participant, media and control events during the active session.

Listener registration belongs to the first step, ahead of both the token and the join.